`sandbox.failIfUnavailable`, left unset or set to `false`, lets Claude Code carry on when its sandbox can't start. The sandbox is the isolation that keeps Bash commands away from your filesystem and network, and without it Claude Code can run those commands unsandboxed. Native Windows has an exception. In strict sandbox mode, which you select on the **Overrides** tab of the `/sandbox` panel, Claude Code on native Windows refuses PowerShell commands other than some excluded ones.

```json
{
  "sandbox": {
    "enabled": true,
    "failIfUnavailable": false
  }
}
```